Sometimes a Claude skill, meaning saved instructions for a single task, is meant for the organization and not just a few named colleagues. On a Team or Enterprise plan, the person who made it has a second route besides sharing with individuals, provided the admin permits it and skill sharing has not been turned off for the organization. That route is to publish the skill to the organization, which an HR team could do with its first-week plan skill.